**Worked example: porting a browser agent from Python to TypeScript**

The beta browser toolset exists in both the Anthropic Python SDK and the TypeScript SDK, so an agent can move between them. Here `ExampleBrowser` is a placeholder for a real provider's driver, the class that operates the browser. The task relies on the browser use tool, through which Claude navigates, reads, and interacts with webpages.

The Python original:

```python
from anthropic import Anthropic
from example_browser_provider import ExampleBrowser  # made-up provider

client = Anthropic()
with ExampleBrowser() as browser:
    runner = client.beta.messages.tool_runner(
        model="claude-opus-5-6",
        max_tokens=1024,
        tools=[browser],
        messages=[{"role": "user", "content": "Open example.com and summarize it."}],
    )
    for message in runner:
        print(message)
```

The TypeScript port:

```typescript
import Anthropic from "@anthropic-ai/sdk";
import { ExampleBrowser } from "example-browser-provider"; // made-up provider

const client = new Anthropic();
const browser = new ExampleBrowser();
try {
  const runner = client.beta.messages.toolRunner({
    model: "claude-opus-5-6",
    max_tokens: 1024,
    tools: [browser],
    messages: [{ role: "user", content: "Open example.com and summarize it." }]
  });
  for await (const message of runner) {
    console.log(message);
  }
} finally {
  await browser.close();
}
```

Three things change in the port. The method `tool_runner` becomes `toolRunner` and takes one object. The loop `for message in runner` becomes `for await (const message of runner)`. The `with` block gives way to `try` and `finally` with an explicit `await browser.close()`.

The rest carries over. Both versions call through `client.beta.messages`, hand over the driver instance directly as the `tools` entry, and let the SDK's tool runner run the agentic loop of tool calls and results. Both clients shown call the Claude API; on another supported platform, such as Microsoft Foundry, that platform's SDK client is created instead.